No client assertion, and no client authentication parameter other than `client_id`: that is what one kind of app sends when it signs people in with Claude, a feature in beta. Such an app may still choose between putting its authorization parameters in a standard request and pushing them first to the pushed authorization request endpoint. An app of this kind is called a public client.